A developer deciding how a host application should authenticate its own users before they use an MCP client is working on a host concern rather than a protocol concern. For that reason, end-user authentication to MCP clients is listed as out of scope by the group chartered for Model Context Protocol authorization work, the Authorization Interest Group.